A robotics manufacturer's developer wants Claude to fetch files from a supplier's download host. She submits an allow rule and gets status `400` with an error code that mentions credentials, though her request contained no secret:

```text
match.hosts: a network rule of the organization that this API cannot change blocks requests to a host
```

The Claude Tag API, in beta for Claude Enterprise organizations only (`anthropic-beta: experimental-claude-tag-2026-10-21`), uses `credential_host_restricted` for both credential requests and domain entry requests. A domain entry is an allow or block rule in a Bundle. The `match.hosts:` prefix marks the domain entry case.

Here it means that her organization blocks a host she tried to allow, and the blocking entry is one that the API can't change. It might be a read-only entry, or an entry in a Bundle that the API can't change. She can drop the host or change the block in claude.ai.